Marisol, a front-end developer, got tired of confirming every shell command Claude ran while it refactored her component library. She turned on Bash sandboxing in Claude Code with auto-allow, and the prompts mostly stopped. Then one appeared in the middle of a long session, and she wondered whether the setting had switched itself off.

The setting was working as designed. Bash sandboxing is the Claude Code feature in which the operating system limits where Claude's shell commands can write files and which network hosts they can reach. Auto-allow lets Claude Code approve most sandboxed Bash commands without a prompt, but not all of them. Claude Code can still ask about or block some, for example commands that match a Bash deny rule or an ask rule, PowerShell commands, commands in plan mode or auto mode, and commands that set a variable first.